**I set `event: "scheduled_time"` on my listener. Where does the schedule go? I don't see a cron field in the config.**

The schedule lives outside the listener. In the Claude Agent SDK email-agent demo, listeners for the `scheduled_time` event need a cron scheduler to trigger them, and the cron expressions are stored separately, for example in a config file or a database. Each schedule is a `{ listenerId, cron }` mapping that ties a listener's ID to a cron expression, typed in TypeScript as:

```typescript
interface ScheduleConfig {
  listenerId: string;
  cron: string;
}
```

Setting the event type alone is therefore only half the setup. You also add a mapping for the listener's `id` and pass it to the scheduler.